Nobody has to hand out numbers to Model Context Protocol (MCP) proposals manually: an SEP always takes the number of the pull request that first adds its file. SEP-1850 itself came in through PR #1850. That number goes into the file path, `seps/{NUMBER}-{slug}.md`, in the specification repository, where `seps/` is the one authoritative home for every SEP. These rules on location and numbering come from SEP-1850, accepted on 2025-11-28.